Priya runs an insurance claims agent on the Claude API and suspects that the notes it writes between tool calls keep customers waiting. She considers a system prompt instruction that bans this commentary: no plans, notes, summaries or explanations outside tool calls.

The Claude Cookbook's latency optimization eval, published November 2, 2026, tested such an instruction on Opus 5.5 at medium effort, the setting for how thorough the model is. Median (p50) task latency went from 6.2s to 6.0s, and 90th-percentile (p90) latency went from 11.8s to 12.0s. Neither change was significant. The instruction had little to cut, because Opus 5.5 wrote the same amount on its way to the answer with or without it.

Priya can still try the instruction on her own eval, but that result gives her no promise of a speedup. Latency also changes with service conditions, so results may not replicate between runs.